Soil analyses at an agricultural testing lab finish minutes after Claude requests them, so the lab's app replies "started" at once and delivers the report later. A screening rule that looks for lines starting with `DRAFT:` never fires on those late reports.

The app uses async tools, and the rule lives in an AI security server for Inference hooks, which are available only to Claude Enterprise organizations. Both the immediate answer and the later output reach the server as `tool_result` blocks. The API can also add short text for Claude, for example a header in a result or a prefix on each line of late output. A rule that depends on the start of a line, or that spans lines, can miss that output.

Matching inside a line is safer:

```python
lines = block["content"].splitlines()
# Can miss prefixed output: line.startswith("DRAFT:")
hit = any("DRAFT:" in line for line in lines)
```